**I always set private keys to `0600`. With the Claude Platform MCP tunnel proxy, that gets me `open /data/tls.key: permission denied` and the container exits. Isn't `0600` the right mode?**

In this setup, that mode is what causes the exit. The proxy container for MCP tunnels (research preview on Claude Platform) runs as a non-root user, and it can't open the TLS key while the file has mode `0600`. Change the mode with this command:

```bash
chmod 644 data/tls.key
```

The error message shows the path as `/data/tls.key`, while the command uses the relative path `data/tls.key`. Start the proxy again once the permissions are changed.